# Case study: moving a test hook to the background in Claude Code

A team ran its tests from a `PostToolUse` command hook, which Claude Code fires after a matching tool call, and edits felt sluggish.

**Measuring.** They were on Claude Code v2.1.296 or later, where a command hook on a tool event leaves a `Hooks:` line in the debug log when it finishes. `UserPromptSubmit`, `SessionStart`, `Stop`, and several other events do the same. The lines look like this:

```text
Hooks: PostToolUse:Write [.claude/hooks/log-write.sh] finished with status 0 (31ms)
```

Each gives the event and matched value, the bracketed command, any plugin, the outcome, and the duration. Other possible outcomes are `timed out after <N>ms`, `cancelled`, `moved to the background`, and `failed to start`. Their `Notification` hook couldn't be timed this way: that event, like `SessionEnd` and `PreCompact`, logs `completed with status` without a duration.

**The change.** The test script was the slow one, so they made it async:

```json
{
  "hooks": {
    "PostToolUse": [
      {
        "matcher": "Write",
        "hooks": [
          {
            "type": "command",
            "command": "/path/to/run-tests.sh",
            "async": true
          }
        ]
      }
    ]
  }
}
```

**What they had to account for.** Each execution creates a separate background process, so four `Write` calls start four test runs. Results can also arrive late: when the tests finish in an idle session, the JSON response waits for the next user interaction. To have a failure wake an idle session immediately, they would need an `asyncRewake` hook that exits with code 2.